While reviewing a contractor's pull request, a team lead at a digital health startup finds a permission string made of a slash, a dot and two letters, and wants to know how to read it. The string is a scope in SMART on FHIR, the authorization framework for FHIR APIs. Anthropic's Claude for Healthcare plugin documents the grammar in smart-auth.md, part of its fhir-developer skill. SMART v2, the current standard, writes scopes like this:

```
<context>/<resource>.<permissions>

context: patient | user | system
resource: Patient | Observation | * (wildcard)
permissions: c (create) | r (read) | u (update) | d (delete) | s (search)
```

The context is one of three words. The resource is a type such as Patient or Observation, or `*`. Each permission is a single letter, so `rs` after the dot means read and search.